`cold-start-interview` is a skill in the Regulatory Legal plugin for Claude, meant for use on a fresh install. It does three things: it builds the user's watchlist, indexes the policy library and learns the user's materiality threshold, which is the setting the plugin uses to filter its digest. The plugin's marketplace listing gives the aim as letting the monitor surface "signal instead of noise."